**Authenticating a session stream request on Google Cloud**

When a Managed Agents session's events are streamed through Google Cloud (Anthropic managed), the example request to the beta Stream Events endpoint presents a Google Cloud access token where the Claude API example presents `$ANTHROPIC_API_KEY`. The header is still `Authorization` with the `Bearer` prefix:

```bash
-H "Authorization: Bearer $(gcloud auth application-default print-access-token)"
```

The token in that header is the output of the command `gcloud auth application-default print-access-token`.